Mei is the Primary Owner of a retailer's Claude Enterprise organization. Every month a security analyst asks her for screenshots showing how the company's Claude settings measure up to Anthropic's recommendations. She would rather the analyst looked for himself.

That comparison lives in the security center, reached through "Security posture" in Organization settings. Owners and the Primary Owner can open it. Users can also get in through role-based access control (RBAC) when their custom role includes Security posture access, so a custom role with that access fits the analyst. Custom roles apply only to members whose role type is Custom.

One exception matters before Mei plans around this: some organizations, including HIPAA-ready ones, can't give Security posture access through custom roles. If hers is one of them, the custom role route is closed, while Owners and the Primary Owner can still open the page.